Before a landscaping company's quoting agent can run, its developer must pick a size for the virtual screen and a format for the captures. His instinct is the biggest display available, on the theory that more pixels help.

For Claude's computer use tool, moderate sizes are the recommendation. The quoting system is a web application, which suits 1280x800 or 1366x768. If the agent later works in general desktop programs, 1024x768 or 1280x720 fits. Resolutions above 1920x1080 should be avoided because they can cause performance issues, and any higher resolution requires accurately scaled coordinates.

Each screenshot goes back as base64-encoded PNG or JPEG, with relevant metadata such as a timestamp or the display state. Compressing large screenshots can improve performance. The image block in a `tool_result` looks like this:

```json
{
  "type": "image",
  "source": {
    "type": "base64",
    "media_type": "image/png",
    "data": "<base64 PNG data>"
  }
}
```